**Keeping a value out of Anthropic's check**

When a header's value shouldn't appear in the check that Anthropic runs on a proxied request, an administrator has two choices in Claude Code's self-hosted Agent Proxy: have the proxy substitute a placeholder in the check, or have it drop the header from the request. The first is called redaction and the second stripping. For values in a URL's query string, the proxy offers redaction too, though only on a best-effort basis, since it covers the parameter names you list and a secret elsewhere in the URL still reaches the check.